A language teacher would like to choose her class options before students arrive and have them take effect once the lesson starts in Zoom. The contractor writing her Zoom App needs a sequence for carrying those choices into the call.

The partner-built Zoom plugin in Anthropic's knowledge-work-plugins repository describes a pre-meeting setup pattern in its Zoom Apps SDK reference. It relies on the two instances an app can run at once: the main client instance in the main Zoom window and the meeting instance.

1. The user configures settings in the main client instance, which stores them in state.
2. The meeting instance calls `connect()` and listens.
3. When `onConnect` fires, the meeting instance sends `postMessage('getSettings')`.
4. The main client instance receives that in `onMessage` and replies with `postMessage(settings)`.
5. The meeting instance receives the settings in `onMessage` and applies them to the meeting.